Every Friday, Luis, an analyst at a training company, wants to look back over the week's finished Zoom sessions in one batch. Nothing needs to happen while a session is live, so he hopes to avoid building event listeners.

Pattern 5 in the Zoom plugin's guide "Retrieve Meeting Details and Subscribe to Events" suits him. It is titled REST API + Reports, and the guide labels it "Historical Data, Not Real Events". It needs only the `zoom-rest-api` skill, whereas each of the guide's other four patterns chains a second skill.

The guide lists its uses as historical analysis, batch processing, audit logs, compliance reports, backup/recovery systems, and cases with no real-time requirements. Luis's weekly review is batch processing of past meetings, so his code would make ordinary REST calls for report data after each meeting has ended.